**Fields of the `DescribeStatement` response**

The `DescribeStatement` response in the Amazon Redshift Data API has several fields that the redshift-api skill in Anthropic's claude-tag-plugins repository explains. `Duration` is in nanoseconds. `ResultRows` is `-1` until the statement finishes. `HasResultSet` is `false` for DDL/DML such as INSERT, UPDATE and CREATE, which leave nothing to fetch. `RedshiftQueryId` cross-references `SYS_QUERY_HISTORY` / `STL_QUERY` for query tuning. An excerpt of the example response:

```json
"Duration": 3141592653, "ResultRows": 1234, "ResultSize": 65536,
"HasResultSet": true, "RedshiftPid": 12345, "RedshiftQueryId": 678
```